**Whose Plugins Delete Plugin can remove**

Delete Plugin (`DELETE /v1/organizations/plugins/{plugin_id}`), part of the Claude API's Plugins API for Claude Enterprise organizations, acts on both kinds of owner. The target may be owned by the organization or by an individual member, and that member may already have left the organization. Because the deletion is permanent and reaches this far, do not delete a Plugin merely because your pipeline did not create it. A member or an administrator might have added it in claude.ai.